Nobody had edited the inventory-forecasting agent at a bike-parts wholesaler, yet its model requests began running on US-only infrastructure. The developer traced the timing to a colleague who had changed a workspace setting in the Claude Console that morning.

This is how Claude Managed Agents handles data residency. An agent's model configuration can pin `inference_geo`, the setting that determines where model inference runs. When the configuration has no pin, the agent follows the workspace's default inference geo, and it does so on each request. The colleague had switched `default_inference_geo` from `"global"` to `"us"`, so the unpinned agent followed the new value.

Leaving the agent unpinned suits a team that wants the workspace to decide. To set the geography for this agent specifically, the developer pins `inference_geo` in its model configuration, which can still be overridden per session at session creation.